"We don't run on Google. Is this a dead end?" asks the infrastructure lead at an elevator-maintenance firm, who wants to host a service-log agent on the company's existing Kubernetes cluster.

It isn't. Anthropic's Kubernetes walkthrough for self-hosted Claude Managed Agents is written around Google Kubernetes Engine (GKE): it begins with an empty GKE cluster and ends with a session that runs a tool in a sandbox pod. A different kind of cluster goes through the same steps, such as building the images, creating the database and Secrets, and installing the `cma-server` and `cma-sandboxes` Helm charts.

Two things change off GKE: the cluster prerequisites and a few chart values. The firm's cluster still needs Kubernetes 1.30 or later, the Agent Sandbox controller, gVisor nodes and NetworkPolicy enforcement. The lead should review the GKE example values, such as `platform: gke`, rather than copy them unchanged.